**I'm pretty new to this. I have a PDF that's just a scan of paper pages. How does the research-agent demo's PDF skill get the words out of something like that?**

It uses OCR (optical character recognition) and turns the PDF into pictures first. In the `pdf` skill of the research-agent demo (anthropics/claude-agent-sdk-demos), `convert_from_path` from `pdf2image` produces one image per page, and `pytesseract.image_to_string(image)` reads the text from each image. Install both packages beforehand with `pip install pytesseract pdf2image`.

```python
import pytesseract
from pdf2image import convert_from_path

images = convert_from_path('scanned.pdf')

text = ""
for i, image in enumerate(images):
    text += f"Page {i+1}:\n"
    text += pytesseract.image_to_string(image)
    text += "\n\n"

print(text)
```

The loop labels each page's text with its page number before printing everything.